**Do I have to delete and recreate a Bundle to get rid of its instructions?**

*I assumed so, since I can't find a "remove instructions" call.*

No, the regular update request handles it: set `instructions` to an empty string. In Python, with the Claude Tag API (beta, limited to Claude Enterprise organizations):

```python
import anthropic

client = anthropic.Anthropic()

bundle = client.beta.organization.claude_tag.bundles.update(
    "capp_011CZkZjLP1cWxj5EtMmdgbq",
    instructions="",
)
```

The first argument is the ID of the Bundle, which is the named set of access that you attach to Slack channels or workspaces. All of those places share the Bundle's instruction text, so clearing it affects each of them. Deleting a Bundle isn't an API operation anyway. Organization owners and Claude Tag admins can do that only in claude.ai.